**Q: My Foundry portal has no Discover or Build in the top right corner. Am I in the wrong place to deploy Claude?**

You're probably in the right portal with the classic layout showing. The **New Foundry** toggle controls which layout the Microsoft Foundry portal displays, and **Discover** and **Build** belong to the new one. You can turn the toggle on, or stay in the classic layout and use its menus:

| Task | Toggle off (classic) | Toggle on (new) |
| --- | --- | --- |
| Find and deploy a Claude model | **Model catalog** in the left pane | **Discover**, then **Models** |
| View deployments and endpoint details | **Models + endpoints**, under **My assets** | **Build**, then **Models** |

Check the toggle first whenever a set of instructions doesn't match the menus on your screen.